**One terminal command with no request body**

Late in an on-call shift, Aisha, a site reliability engineer, needs to start an agent deployment from a bare terminal. She has an API key and the deployment's identifier, and she has begun drafting a JSON payload without knowing what should go in it.

She can drop the payload. Anthropic's example call to Run Deployment Now, a beta endpoint of the Claude API that runs a deployment immediately, is a POST with no body. It declares the empty body with `Content-Length: 0`:

```bash
curl https://api.anthropic.com/v1/deployments/$DEPLOYMENT_ID/run \
    -X POST \
    -H 'Content-Length: 0' \
    -H 'anthropic-version: 2026-10-21' \
    -H 'anthropic-beta: managed-agents-2026-04-01' \
    -H "Authorization: Bearer $ANTHROPIC_API_KEY"
```

Aisha sets `DEPLOYMENT_ID` and `ANTHROPIC_API_KEY` in her shell first. The key travels as a bearer token in the `Authorization` header, and the deployment's identifier sits in the URL path.